Developers who want to see advanced AI agent capabilities working in practice, and then implement those capabilities in production with Claude on Vertex AI, can watch a technical workshop devoted to that subject. Anthropic lists it on demand with its webinars on claude.com, under the title "Building with Advanced Agent Capabilities for Claude on Vertex AI".